Knowing her client watches every expense, a contractor speeding up a live-auction description writer quietly deletes one idea from her proposal because it would raise the Claude API bill.

The idea should go back in. Several latency levers cost money: fast mode, pre-warming, a longer cache duration, keep-alives, hedged requests, concurrent subagents, a larger model or a higher effort level. When one of them fits the workload, as fast mode can for long visible output, it keeps its line on the shortlist, marked as costing more. Hiding it is as wrong as pushing it. Wherever the proposal states prices, this lever's price appears too, taken from current pricing and not from memory. If the client's cost limit rules it out, the line is labeled "above your cost limit" and stays. Measuring it is billed, so that run needs the client's approval.